**Checking breakfast, refundability and cancellation terms for a hotel**

A traveler weighing a hotel stay may want to read the breakfast terms, see whether the stay is refundable, and check the cancellation terms. Reviewing those points, along with comparing room offers and inspecting a property's details, is help that one plugin in the Claude marketplace claims to give in its listing. That plugin is Brek - Hotel Wholesale Booking.